**A background agent I launched from `claude agents` pushed its work and opened a draft pull request without checking with me. I assumed it would stop and ask first. Is this a bug?**

It is intended behavior in Claude Code. Version 2.1.198, released July 1, 2026, changed background agents launched from `claude agents` so that they commit, push and open a draft PR when they finish code work in a worktree. Stopping to ask, which you expected, was what they did before that release.

The change was described for a specific case: the agent is a background agent, it was launched from `claude agents`, and it finished code work in a git worktree. The pull request that it opens is a draft.